Helen teaches pottery classes and has stared at the same Facebook post for twenty minutes. Her opening line is flat, and she does not want to exaggerate in order to fill seats. She would like wording that reads naturally on her studio's Page and stays honest. The Facebook Posts Skills - Automations.app plugin, which is listed in the Claude marketplace, has a caption-writing skill called `facebook-post-copy-variants`. The listing states that it writes native organic Facebook Page post captions with clear hooks, specific proof and a truthful call to action. The hook is what Helen's weak first line is missing, and the truthful call to action matches her wish not to oversell. One limit applies: the skill is for organic Page posts only, not Ads, Reels or publishing. It writes the caption, and posting it remains Helen's step.